The TTL walk is a simulation for estimating Claude prompt cache hit rate when an application has no usage data but does log request timestamps. TTL is the cache entry's time to live. Sort the timestamps, then step through them and count a hit whenever the gap to the previous request is <= the TTL. Comparing each request only with the one before it works because cache reads refresh the entry.